Can a Claude API request skip thinking? On Claude Opus 5.5, Claude Opus 5.6 and Claude Sonnet 5.6 it cannot: effort is the sole control on Opus 5.5, and Sonnet 5.6 rejects `between_tools` with a 400. Two earlier models allow it, provided effort stays at `high` or lower. For Claude Sonnet 5.5 the setting is `thinking: {type: "between_tools"}`, because `disabled` gets a 400 there. For Claude Opus 5 the setting is `thinking: {type: "disabled"}`, which fails with a 400 once effort is raised to `xhigh` or `max`.